Marisol leads a regional sales team at a packaging supplier. Her reps already use Claude to draft call notes, and she wants business data about their prospects available in the same place so they can decide which companies deserve a call this week.

D&B Hoovers is a connector listed in the Claude marketplace that addresses this. It brings D&B commercial intelligence directly into Claude, and its listing says it helps sales and revenue teams do three things with buying signals: identify them, prioritize them and act on them. That sequence matches Marisol's problem, since her reps need to spot interest, rank it and follow up. To set it up, she goes to the D&B Hoovers page in the Claude marketplace and selects "Add to Claude".